Asset Fiat Values (`DAILY_ASSET_PRICING`) is a TRES Finance pricing report with hourly data. The tres-report-analyzer playbook in the TRES Finance plugin for Claude Code tells Claude to state the date the export covers and the number of unique assets with pricing, and to list assets whose Price Source is "manual", meaning manually overridden prices. Claude then finds the largest price swings within the 24-hour period (max vs. min for the same asset), looks for missing hours, and compares prices across platforms, because the same asset on different platforms should have similar prices.